**The `MCP-Protocol-Version` HTTP header**

`MCP-Protocol-Version` is the HTTP header that carries the protocol version under SEP-2575, the Model Context Protocol (MCP) proposal "Make MCP Stateless" created 2025-06-18. It informs the server which version of the MCP specification the client is using for that specific request.

```
MCP-Protocol-Version: 2025-06-18
```

On the HTTP transport the version MUST be passed this way, and the header is mandatory. Servers should reject a request whose version is missing or unsupported. SEP-2575 is Final and preserved as a historical record; the current MCP specification is authoritative.